**Q: If I hand over several versions of an agreement and ask "how has the termination clause evolved", that's the kind of thing the commercial-legal amendment-history skill is meant for, right?**

Yes, on both counts. The description of the amendment-history skill in the commercial-legal plugin of Anthropic's claude-for-legal repository says to use it when a user uploads multiple versions of an agreement, and "how has [provision] evolved" is one of the requests it lists. The others are "what changed in this contract over time", "show me the amendment history" and "where's the latest [clause]". These requests cover the skill's two jobs: summarizing all changes across a base agreement and its amendments, and tracing one provision through each version.